Users of Rafael's science-blog drafting tool write the way people talk. They type "go on" or "one more", and Rafael's workaround has been a notice telling them to restate the topic in every message. They ignore it, and he would like to take it down.

Sending the complete conversation history to the Anthropic API makes the notice unnecessary. Suppose a writer asks "Define quantum computing in one sentence", receives Claude's definition, and then types "Write another sentence". When the request includes the first question as a user message, the definition as an assistant message and the follow-up as a new user message, Claude understands the follow-up as a request to expand on that definition. The understanding comes from the history in the request, so Rafael's code must keep the list and send all of it each time. The API stores none of it.